`claude-agent-sdk` is the pip package for the Python Claude Agent SDK, and `claude_agent_sdk` is the module that code imports from. The April 2026 Claude Cookbook vulnerability detection notebook installs the package together with `python-dotenv`, then imports eight names covering options, the client, `query`, and the message and block types.

```
pip install -U claude-agent-sdk python-dotenv
```

```python
from claude_agent_sdk import (
    AssistantMessage,
    ClaudeAgentOptions,
    ClaudeSDKClient,
    Message,
    ResultMessage,
    TextBlock,
    ToolUseBlock,
    query,
)
```